**Troubleshooting: Claude replies in text when it should have called a tool**

An application on a recent Claude Opus model defines a weather tool through the Claude API. Users ask whether to bring an umbrella today, and Claude sometimes answers without requesting the tool. The definition follows the typical shape:

```json
{
  "name": "get_weather",
  "description": "Get current weather for a location",
  "input_schema": {
    "type": "object",
    "properties": {
      "location": {"type": "string", "description": "City and state, e.g., San Francisco, CA"},
      "unit": {"type": "string", "enum": ["celsius", "fahrenheit"], "description": "Temperature unit"}
    },
    "required": ["location"]
  }
}
```

**Check the name.** It should be clear and descriptive, in the style of `search_database` or `send_email`. Here `get_weather` passes, so the name needs no change.

**Check the description.** Claude uses a tool's description to decide when to use that tool, and detailed descriptions are recommended for this reason. The one above says what the tool does and gives no condition for calling it. Recent Opus models are more conservative about reaching for tools, and adding trigger conditions to the description gives a measurable lift in should-call rate, the share of tool-worthy requests that lead to a call.

**Fix.** Make the description prescriptive about when to call. For a pricing or news tool, the wording could be "Call this when the user asks about current prices or recent events". The weather tool gets the same treatment:

```json
"description": "Get current weather for a location. Call this when the user asks about current conditions or temperature in a place."
```

The `name` and `input_schema` stay as they were; only the description text changes.